`end_turn` is the `stop_reason` that the `message_delta` event reports in the example web search stream from `claude-opus-5-6` on the Claude Messages API. By then the same stream has already carried the search call, the search results and the written answer. A `message_stop` event follows and closes it. The `usage` field is omitted below:

```sse
event: message_delta
data: {"type":"message_delta","delta":{"stop_reason":"end_turn","stop_sequence":null}}

event: message_stop
data: {"type":"message_stop"}
```